**Q: Got `credential_host_unreachable_error` in a Claude Managed Agents session. Is the remote host down?**

Despite the name, this error is about a mismatch in configuration. In the beta Managed Agents API, a `session.error` event of type `credential_host_unreachable_error` means that an `environment_variable` credential lists a host in `auth.networking.allowed_hosts` that the environment's network policy does not permit.

The error object tells you where to look. `credential_id` identifies the affected credential, and `vault_id` identifies the vault that contains it. Both come alongside the usual `message` and `retry_status` fields. Compare that credential's allowed hosts with the environment's network policy to find the host that the policy blocks.